**We shipped a skill for one of our policies, but reviewers keep flagging the same violations. How should we be measuring this, and what might be wrong?**

Those review comments are the lagging indicator in Anthropic's AI-native SDLC playbook: PR review findings that cite the policy. They should fall towards zero once the skill applies the policy while code is written. When they don't, the playbook names two causes. Either the skill isn't triggering, or its text has drifted from the official policy. There is also a leading indicator, the time from the policy owner approving a policy change to the updated skill merging, which you take from the PR on the skill folder.